**Q: Could I see a full Java example of making a vault in Claude Managed Agents, with a readable label and some extra data attached?**

A vault stores the credentials that sessions use for MCP servers. You create one through the beta namespace of the Anthropic Java SDK by building `VaultCreateParams`, where `displayName` is the readable label and `metadata` carries your own key-value entries:

```java
import com.anthropic.core.JsonValue;
import com.anthropic.models.beta.vaults.VaultCreateParams;

var vault = client.beta().vaults().create(VaultCreateParams.builder()
    .displayName("Alice")
    .metadata(VaultCreateParams.Metadata.builder()
        .putAdditionalProperty("external_user_id", JsonValue.from("usr_abc123"))
        .build())
    .build());
System.out.println(vault.id()); // "vlt_01ABC..."
```

Two builders are nested here, so `build()` appears twice: once to finish the metadata and once to finish the vault parameters. Keep the returned ID, because adding credentials and attaching the vault to a session both use it.